**Headers on an Approve Spend Limit Increase Request call**

The example call to the Claude API's Approve Spend Limit Increase Request endpoint, which approves a member's pending request for a higher spend limit, sends three headers:

```bash
-H 'Content-Type: application/json' \
-H 'anthropic-version: 2026-10-21' \
-H "Authorization: Bearer $ANTHROPIC_API_KEY"
```

`Authorization` carries the API key after the word `Bearer`. `Content-Type` marks the body as JSON. `anthropic-version`, an optional string header on this endpoint, is set to `2026-10-21`.